**Q: Our organization has a Priority Tier commitment and runs Claude Opus 4.8 today. Will it cover Claude Opus 5.6 once we change the model ID?**

No. Priority Tier isn't supported on Claude Opus 5.6. An organization that holds a commitment has to plan its Claude Opus 5.6 capacity separately. This applies to migrations from Claude Opus 4.8, 4.7, 4.6, 4.5 and 4.1.

Two facts about the Claude API are useful for that planning. Claude Opus 5.6 shares rate limits with Claude Opus 5.5, custom limits included. It also has its own ramp limit, so heavy traffic should move to `claude-opus-5-6` gradually.